"Add the header, or use an API key that is scoped to a workspace." The Claude API ends a 400 `invalid_request_error` with that advice when a Developer API key scoped to the whole organization makes a call without saying which workspace to use. The missing header is `anthropic-workspace-id`, and such a key needs it on every Claude API request. Adding it everywhere is a mistake, though, because Admin API requests reject the header and must go out without it.